**`Dependency "<dep>" (required by <plugin>) is in marketplace "<marketplace>", which is not in the allowlist`**

Claude Code shows this error when a plugin's dependency is in a different marketplace, meaning a different plugin catalog. Cross-marketplace resolution is off by default. Install the dependency yourself from your shell at the same scope as the plugin, passing the `--scope` you're installing the plugin at, and then retry:

```shell
claude plugin install <dep>@<marketplace> --scope <scope>
```